**If the Compliance API was off for a stretch, do the missing Transcripts get backfilled when we enable it?** *Asking about Enterprise Frontier Safeguards on Claude Platform on AWS.*

Don't count on it. In a workspace on Enterprise Frontier Safeguards (EFS, in beta), requests sent while the Compliance API is off might not have a Transcript, and turning it on afterward doesn't guarantee one. Transcripts are what Anthropic sends to your **Safety Case and Transcript storage** bucket for your team to read.

Confirm that the Compliance API is on before the first request, and keep it on. The **Compliance API** toggle is on the Compliance page in the Claude Console. During EFS setup, open that page in another tab so you stay on the Data retention page until you save.